**Finding the moment a long session was summarized**

Museum archivist Olumide spends a whole afternoon cataloguing letters with an agent in one long conversation. Reviewing the transcript afterward, he wonders whether the agent's working context was condensed along the way, and when. The developer who supports him has been estimating it from message counts.

The cataloguing agent is built with Managed Agents on Amazon Bedrock, and the beta Claude API reports this directly. On the session stream, `GET /anthropic/v1/sessions/{session_id}/events/stream`, an `agent.thread_context_compacted` event indicates that context compaction, meaning summarization, occurred during the session. The event has three fields: `type`, `id` and `processed_at`, a date-time timestamp of when compaction was processed. The summary text is not among them.

The developer can watch for that event type and draw a divider in the transcript at its `processed_at` time, which shows Olumide where compaction fell.